**`role_assignment` events for skill sharing**

`role_assignment` is the event type under which skill sharing in a Claude organization is captured, both in the audit log and in the Compliance API. These events show who shared a skill or plugin and with whom. They also show the kind of share: peer-to-peer, to a group, or organization-wide, with that last kind applying to skills only. The audit log holds the share event alone and doesn't capture what the shared skill or plugin contains.